**Q: How can I tell whether an existing vault is ready for a Claude CMEK key?**

Run this in the Azure CLI or Cloud Shell before creating the customer-managed encryption key (CMEK):

```bash
az keyvault show --name <your-vault-name> \
  --query "{sku:properties.sku.name, rbac:properties.enableRbacAuthorization, purge:properties.enablePurgeProtection, pub:properties.publicNetworkAccess, net:properties.networkAcls.defaultAction, ipRules:properties.networkAcls.ipRules, uri:properties.vaultUri, tenantId:properties.tenantId}"
```

In the output, `rbac` (from `enableRbacAuthorization`) must be `true`. So must `purge` (from `enablePurgeProtection`). If `purge` shows `false` or `null`, turn on purge protection first, knowing that it can't be turned off again afterward. The tier and network fields have requirements of their own.

Copy two values from the result: `uri`, which is the vault's `vaultUri`, and `tenantId`. Whoever adds the key in Claude needs both, along with the key name.